Kenji maintains a large TypeScript service where three different classes have a method called `save`. A plain text search for the word returns hundreds of hits, and he wants Claude to find only the callers of one specific method and to notice when a change breaks the types.

The `LSP` tool in Claude Code fits here. It provides code intelligence via language servers, the programs that understand a programming language's symbols and types. Through it Claude can jump to definitions, find references, and report type errors and warnings. For Kenji's task, Claude can go to the definition of the `save` method he means, find the references to it, and report type errors or warnings in the code. If he wants a subagent to have the same ability, `LSP` is the exact name to put in that subagent's tool list.